**Decision guide: where to turn when a Zoom SDK integration fails**

These decisions follow the SDK logs and troubleshooting reference in the Zoom plugin for Claude, a partner-built plugin found under `partner-built/zoom-plugin` in the GitHub repository anthropics/knowledge-work-plugins.

**Is the code you are seeing 0?**
Confirm that it is a failure before reporting it. The reference warns that 0 may mean success, and it advises checking the SDK docs because 0 often signals success rather than an error.

**Which log retrieval guide applies?**
The choice depends on which Zoom SDK the app uses. Both guides are Zoom's official instructions for collecting logs.

| SDK | Official log retrieval guide |
|---|---|
| Meeting SDK | https://developers.zoom.us/blog/msdk-log-retrieval-instructions/ |
| Video SDK | https://developers.zoom.us/blog/vsdk-log-retrieval-instructions/ |

**What if the guide link is broken?**
A note addressed to LLMs and agents covers this case. When the log retrieval URLs return 404 or have moved, the agent should perform a web search for "zoom sdk log retrieval instructions" to find the current documentation.

**Where does the request for help go?**
Two destinations are listed for Zoom developers. The developer forum at https://devforum.zoom.us/ takes posts, while developer support at https://devsupport.zoom.us/ is where a support ticket is opened.

**Is the request to Zoom support complete?**
It should carry four things: error codes, reproduction steps, log files and the version of the SDK. Suppose a Windows app built on the Meeting SDK reports code 100000400, which the reference's error table defines as "Meeting join failed". The developer would collect logs using the Meeting SDK guide, then send them with that code, the SDK version and a description of the steps that trigger the failed join.